Suppose a TypeScript application built on Claude Managed Agents needs its agent updated. Under the recommended workflow, the application code does not make that update: its job is to start sessions with the agent ID it has stored. The agent, like the environment, is described in a file under version control, and creating or updating it is left to the CLI. In-code creation is meant for situations that require programmatic provisioning. The command that syncs those files is `ant apply`.